**Questions and answers for people who approve an agent's launch**

These answers draw on the five-phase playbook that Anthropic's forward deployed engineering (FDE) team uses with enterprise customers.

*How much judgment should the go-live decision take?*
Little, according to the playbook, which says the decision at step 11 in Phase 4 should be "close to mechanical." Stakeholders already agreed to the acceptance criteria in Phase 2, and Phase 3 produced the evidence against them.

*What gets recorded, and who signs?*
The team documents the go/no-go decision together with the evidence. Sign-off comes from the business sponsor and any required governance stakeholders.

*What rules govern the eval set behind that evidence?*
Six apply regardless of where the data came from. Inputs are frozen as the agent sees them, without pre-cleaning or cherry-picking. The mix of common paths, edge cases and known hard variants matches production. Each case keeps its rationale and not only a pass/fail label. The set is versioned and locked, a held-out set is maintained, and sensitive data handling is agreed before any of it moves.

*When does the agent enter the production environment?*
That happens at step 09, after it clears the bar on the golden dataset, the set of real cases used to measure it.

*What does the build team do at that point?*
It moves the MCP servers (which connect the agent to company systems), containers and agent runtime into production. Each tool is repointed at production systems of record with production credentials. The team also integrates surrounding systems such as ticketing or document stores, builds the trigger workflow that starts the agent, deploys the agent UI, and implements the agreed agent identity, access controls and entitlements.

*How is that setup verified?*
The playbook recommends a production smoke test showing that the agent reaches every tool and can complete a case.